A clinic student complains to a classmate that he spent an entire afternoon working out which statute governed his client's problem and had not yet begun reading anything useful.

That complaint matches the rationale behind the `research-start` skill in Anthropic's legal-clinic plugin, from the anthropics/claude-for-legal repository. The skill calls legal research essential to clinical education, but says the initial phase (figuring out what to research, finding the right statute, understanding the framework) is often the most time-consuming and least educational part. Students spend hours finding the starting point before the actual research begins.

The skill supplies that starting point: statutes to check, case law areas, and search terms for Westlaw and CourtListener. Its warning reads: "None of it is verified. None of it is authoritative. All of it is a lead for the student to run down."